`git+ssh://git@github.com/anthropics/anthropic-sdk-python.git` is the address that `pip` takes to install the Anthropic SDK for Python from source via git. It points to the SDK's GitHub repository, anthropics/anthropic-sdk-python, over SSH. The repository's CONTRIBUTING.md gives the full command under the heading "Using the repository from source":

```sh
$ pip install git+ssh://git@github.com/anthropics/anthropic-sdk-python.git
```